A tooling developer keeps three separate scripts for changing workspaces, one per hosting option, and wants to merge them.

The Update Workspace examples for the Claude API, Claude Platform on AWS and Google Cloud (Anthropic managed) share the headers `Content-Type: application/json` and `anthropic-version: 2026-10-21`, plus one JSON body:

```json
{
  "display_color": "#6C5BB9",
  "external_key_id": "ekey_01SDCCSbTxrXDpWc1phhtcfK",
  "name": "Workspace Name",
  "tags": {
    "env": "prod",
    "team": "platform"
  },
  "user_profile_id": "uprof_01SDCCSbTxrXDpWc1phhtcfK"
}
```

They differ only in the URL (`api.anthropic.com`, `aws-external-anthropic.$AWS_REGION.api.aws`, or `claude.googleapis.com` with a longer path), the authentication (API key, AWS SigV4 signing or Google access token) and the `anthropic-workspace-id` header on AWS.

He can build the body once and switch the rest per platform, with two cautions. An attached `external_key_id` or `user_profile_id` cannot be replaced or removed, and on Claude Platform on AWS the `external_key_id` for an AWS KMS key is its ARN.